A print shop manager has twelve prospects and plans to write one email, swapping in each person's name, company and industry so that it feels personal.

Anthropic's Small Business plugin includes the outreach-composer skill, which rejects this approach, known as merge-field personalization. Its gotchas file shows the pattern to avoid:

```
Hi {{first_name}}, I noticed {{company}} is doing great work in the
{{industry}} space.
```

Recipients recognize a template instantly, the skill says. A message that would fit any company after changing two words is not personalized, and labeling it personalized is worse than sending it plain.

Claude is to open each message with that company's own trigger, the specific reason for contacting that business. Twelve prospects therefore get twelve different first lines. When one of the print shop's prospects has no trigger, that message is shorter and honestly cold.